**Three ways to retrieve tasks in Asana, compared**

The endpoint reference in the asana-api skill (part of the asana plugin in Anthropic's anthropics/claude-tag-plugins repository) describes several routes to a set of tasks. In the paths below, names ending in `_gid` stand for Asana's string identifiers.

| Route | Required input | Notes |
|---|---|---|
| `GET /tasks` | `project`, `tag`, `section`, or `assignee` plus `workspace` | Optional `completed_since`, `modified_since`, `opt_fields` |
| `GET /projects/{project_gid}/tasks` | The project in the path | Offset-paginated; same rows as `GET /tasks?project=` |
| `GET /workspaces/{workspace_gid}/tasks/search` | The workspace in the path | Premium only; no offset pagination |

The general list, `GET /tasks`, needs one of its scoping choices, and `assignee` counts only when `workspace` accompanies it. The skill's script `scripts/asana_tasks.sh` drives this endpoint.

For a single project, the project route and `GET /tasks?project=` are interchangeable in the rows they return. A neighboring path, `GET /projects/{project_gid}/project_statuses`, returns something different: the status updates posted on the project.

Advanced search offers the widest set of filters: `text`, `assignee.any`/`.not`, `projects.any`/`.all`/`.not`, `sections.any`, `tags.any`, `completed`, `due_on` along with `due_on.before`/`.after`, `created_at.*`, `modified_at.*`, `is_subtask` and the custom-field predicates `custom_fields.{gid}.*`. Its `sort_by` parameter accepts `due_date`, `created_at`, `completed_at`, `modified_at` or `likes`, and `sort_ascending` is also available. Search returns at most 100 results in an unstable order. The reference therefore says to page by hand, sorting on `created_at` and adding `created_at.before`.